A meal-kit company's backend has home-made middleware that rejects callers from unknown addresses before forwarding prompts to the Claude API. A reviewer points out that someone holding a leaked API key would skip the middleware and call Anthropic directly.

IP allowlisting, in beta, puts the check on Anthropic's side, for covered requests across the whole organization. In a Claude Platform organization, an admin or owner sets it up in the Claude Console:

1. Open the Security page at platform.claude.com/settings/security.
2. Turn on the **IP allowlist** toggle.
3. Click **Add entry**, enter addresses or ranges separated by commas, and press Enter.
4. Click **Save** and confirm.

Turning on the toggle does nothing by itself, because nothing changes until the save. The list should include every network that servers, CI, and users connect from, including the admin's current one. Changes can take up to 15 minutes to apply.